An observability engineer opens her dashboard and finds a week-long gap in telemetry from several developers' Claude Code sessions. Nobody reported anything, because the sessions themselves appeared to work. The cause turned out to be the helper she had configured for OpenTelemetry headers, `otelHeadersHelper`, which had been failing.

Claude Code 2.1.275, from September 17, 2026, added a startup warning for this case. When an `otelHeadersHelper` is configured and it fails, Claude Code shows a warning as the session starts. The purpose is to get sessions that would otherwise silently export no telemetry noticed.

Her practical steps are to have developers run `claude --version` to confirm they are on 2.1.275 or later, and to ask them to report that warning if they see it at startup.